**Thinking on Claude Haiku 5.5: control and portability**

Claude Haiku 5.5 offers adaptive thinking, in which the model decides how much to think and the effort parameter steers that decision. The thinking blocks it returns have a restriction on where they can be used. They work in the account that produced them and in accounts linked to that one, and they do not work in any other account.